**Q: I was told that dynamic client registration is mandatory for an OAuth-protected Claude connector. Our authorization server doesn't support it. Are we stuck?**

No, dynamic client registration is one of three options. Claude needs a way to obtain an OAuth client identity for your MCP connector, and any of these works:

* **Dynamic client registration (DCR, RFC 7591):** your authorization server metadata includes a `registration_endpoint`.
* **Client ID Metadata Documents (CIMD):** the metadata advertises `"client_id_metadata_document_supported": true`.
* **A pre-registered client:** you use credentials that were registered ahead of time.

If none of the three is available, Claude can't obtain a client identity and OAuth discovery fails. That failure can surface as "Couldn't reach the MCP server" even while your MCP endpoint is reachable.